`memory` and `effort` are optional fields of `AgentDefinition`, the TypeScript Agent SDK type that configures a subagent in code. `memory` selects the agent's memory source and takes `'user'`, `'project'` or `'local'`. `effort` sets the agent's reasoning effort level, either as one of the named levels `"low"`, `"medium"`, `"high"`, `"xhigh"` and `"max"`, or as an integer.

```typescript
// Fields of AgentDefinition
memory?: "user" | "project" | "local";
effort?: "low" | "medium" | "high" | "xhigh" | "max" | number;
```